`beta/organization/claude_tag/bundles/targets` is where the Claude Tag API keeps Bundle targets, objects of type `beta_claude_tag_bundle_target`. Each one records a single Bundle attached to a single Slack channel or Slack workspace. The target's ID is opaque and is never the channel's or workspace's own ID. A given Bundle and channel or workspace always produce the same target ID, including after a detach followed by a new attach. The API is in beta for Claude Enterprise organizations only.